The product counsel at a software firm has an awkward answer to a basic question. Her company sells a product with AI in it, and its staff also use outside AI tools every day. She is unsure how a setup document would describe that.

The practice profile written by the cold-start-interview skill in Anthropic's `ai-governance-legal` plugin (claude-for-legal repository) handles this in its Company profile section. The **AI role** field takes Builder, Deployer or Both, plus what that means for the particular company. A builder profile, where applicable, records the type of AI built, the customer segments, whether models are trained or fine-tuned, and whether the AI makes consequential decisions. A deployer profile, where applicable, records the AI tools in use, where AI touches the product or operations, and who owns the vendor relationship. Her firm would be Both and would fill in each profile.